assistant-diff is a skill included in the Telnyx AI plugin, which is listed in the Claude marketplace on claude.com. It takes two synthetic Telnyx AI assistant configuration snapshots and compares them for changes in three settings: the model, the tags and the webhook timeout. The plugin's listing sets a limit on its use: "Use for configuration review, not conversation performance."